On Thursday morning, a product manager for a documentary streaming service sees that videos are taking longer to begin than they did a week ago. The chart shows the change clearly. Her director wants to know the reason.

For a question about why a number shifted, the Bitmovin plugin for Claude includes `bitmovin-observability-root-cause-analysis`. This skill performs root-cause analysis for a video QoE (quality of experience) metric that moved. The metrics it names are startup time, rebuffer ratio, error rate, bitrate and video-start-failures. It does the analysis using the Bitmovin Observability MCP. Her symptom, slower starts, is startup time, the first metric on that list, so asking Claude why startup time rose is the kind of request the skill is written for.